**Q: My understanding is that `defer_loading` is a free optimization, so we should set it on every Claude API project. Correct?**

Not quite. Tool search lets Claude load a tool's definition only when it needs it, with `defer_loading` set on the rarely-used tools. The search is an extra step, so it has to earn its place. It pays once your tool schemas run past roughly 10K tokens. Below that size, the search step is overhead. Projects that connect MCP servers reach the threshold fast, which makes them the usual candidates, while a project with a few compact tools is better left alone. Mark the seldom-called tools rather than all of them, and validate against your eval, because deferred context can cost the model extra discovery turns and a smaller prefix is not automatically a cheaper task.